# Admin Note: Data Exports on Claude Team and Enterprise Plans

On Claude Team and Enterprise plans, the way a person exports data depends on their role in the organization.

**Members.** Self-service export depends on an organization setting named "Allow members to export their own data". An Owner or Primary Owner has to turn it on. After that, a member exports their own chats by going to Settings > Privacy and clicking "Export data". When a member reports that the button isn't there, an owner should check this setting.

**What a member receives.** The export holds the member's own chats plus links to the artifacts they own. The contents of files they uploaded are left out, and there is no separate folder for Claude Meetings (beta) yet. The artifact entries are links, and a member who leaves the organization may be unable to open them.

**Primary Owners.** A Primary Owner looking for "Export data" in personal settings won't find it, because that role doesn't see the button. Primary Owners work from Organization settings > Data and privacy, which exports the data of the entire organization.

**New joiners.** Someone arriving with a personal Claude account doesn't need an export to bring work along. Much of it can go directly into the organization's workspace, provided the personal account and the organization use the same email address. Tell joiners in advance that some of their work will not move.